Retry logic for the beta Claude Tag API, which serves Claude Enterprise organizations, should leave the request as it is, back off exponentially, and stop after a limited number of attempts. It shouldn't simply resend a call that creates a Claude Tag Bundle or one that concerns a Bundle's plugins or repositories. The statuses handled this way are `503`, which normally passes, and `500`, which marks an internal error.